**Is a single `max_tokens` value enough for all our Claude Opus 5.6 requests with threshold compaction, given that some run at high-end effort settings?**

There are two floors to respect. Claude Opus 5.6 (`claude-opus-5-6`) writes long summaries, and in threshold compaction, the beta feature that summarizes older context at a token threshold, `max_tokens` caps the summary as well. Set it to at least 16,000 on that model. For requests at the `xhigh` or `max` effort level, set it to at least 64,000 and stream the response. So a shared value of 16,000 falls short for those two effort levels. Going too low is easy to miss, because the summary can be cut off or missing while the API returns no error.